**Q: What does a Zoom app need in order to work with line keys in Zoom Phone, and are the suffixes mandatory there?**

Three scopes on the `line_keys` resource cover the Line Keys APIs, as listed in the granular OAuth scopes reference of the partner-built Zoom plugin in anthropics/knowledge-work-plugins. Getting line key position and settings information uses `phone:read:line_keys`. Batch updating that position and settings information uses `phone:update:line_keys`. Deleting a line key setting uses `phone:delete:line_keys`. As for suffixes, every one of the three is listed in three forms: with no suffix, with `:admin` and with `:master`. The read scope, for instance, appears as `phone:read:line_keys`, `phone:read:line_keys:admin` and `phone:read:line_keys:master`.